**What would a unified Claude pilot actually tell me? And if leadership moves everyone on the same day, do I lose that visibility?**

In Claude Enterprise, piloting unified Claude (chat and Claude Cowork in one conversation) with a small group can show you four things:

- The same members' spend before the move, next to their spend after it.
- The work members start handing to Claude, and what they say about it.
- Who nears a spend limit, who reaches one, and how requests for more reach you.
- What a change to a spend limit or a model setting does before it applies to everyone.

A pilot is only one way to proceed. If your whole organization moves together, you have the same data and the same controls, and you read the numbers and adjust as you go.